**Four origins of organization-specific security concerns**

A team's security concerns can come from the technology it runs, such as GraphQL, gRPC or a specific cloud provider. They can come from compliance requirements like GDPR, HIPAA and PCI DSS, from vulnerabilities particular to an industry such as financial services or healthcare, or from custom frameworks and libraries. These four are the reasons that the documentation of the Claude Code Security Reviewer Action (anthropics/claude-code-security-review) gives for offering custom security scan instructions alongside its default scan.